The advisor tool (beta, type `advisor_20260301`) can be left out of `tools` in a follow-up Messages API request even though the history still holds `advisor_tool_result` blocks. The Claude API accepts such a request and retains those earlier blocks, but the model cannot consult the advisor during it. Two conditions must be met. No advisor call may still be pending, and the request must still send the `advisor-tool-2026-03-01` beta header, which the API needs in order to accept the history blocks. The header's coverage extends to `advisor_tool_result` blocks and not to thinking blocks.